**How to enable the Claude Projects beta for a Team or Enterprise organization**

This guide is for administrators. The new Projects is the Claude feature in which Claude runs related work as parallel threads. Anthropic announced in its Claude changelog on November 30, 2026 that the feature was in beta on Team and Enterprise plans, and it filed the entry under the department "IT and admins."

1. **Confirm the plan.** The beta announced that day applies to Team and Enterprise plans.
2. **Check eligibility.** Projects works for eligible organizations. The admin Help Center article covers eligibility, and it covers setup as well, so it is the document to read before enabling the feature.
3. **Find an Owner.** Owner is the role that Anthropic names for this step: an Owner can turn Projects on.
4. **Open the setting.** The Owner goes to Organization settings > Projects and turns on Projects there.

Two questions may come up during a rollout, and the announcement answers both.

*Which platforms does it cover?* In an eligible organization, Projects works on web, desktop, and mobile.

*What happens to projects the organization already has?* According to Anthropic, existing projects stay.

When describing the change to colleagues, an administrator should call it a beta, since that is the status Anthropic gave the new Projects on Team and Enterprise as of November 30, 2026.